Marcus maintains a returns agent on the Claude API whose prompt is mostly a store rulebook. He has spent a week trying to shrink what each request sends. The Claude Cookbook's latency optimization guide (November 2, 2026) considered three input-token levers for a similar example agent and ruled out all of them.

Sending fewer input tokens didn't fit, because most of the prompt was the policy manual that the tasks needed. Pre-warming the prompt cache didn't fit, because the prompt was too short for it to matter. Message threads, which avoid resending the conversation, didn't fit either, because tasks took too few calls for the per-call saving to add up.

These verdicts describe that agent's shape, so Marcus should check three things in his own: how much of the prompt is required, how long it is, and how many calls a task takes. The guide did keep prompt caching on.